A platform engineer at a logistics company looks after Claude for both the developers and the office staff, and she wants to know whether anything that changed in the second week of December 2026 needs her attention. Anthropic's changelog post "Also shipped this week: December 7–11", published on December 12, 2026, answers that. It announced that developers could pick up where they left off in Claude Code, and that admins got new controls for Claude Code and for Claude Desktop on third-party (3P), the setup in which Claude runs through a provider the organization chooses. The developer items are undoing a cleared conversation and resuming a stopped workflow. The admin items cover the Claude Code sandbox, the "Always allow" setting, the Microsoft 365 firewall allowlist, connector sign-in headers and live artifacts.